**How many test calls are enough before I trust the new Compose project behind my Claude Enterprise MCP tunnel?**

There's no fixed count. During a no-gap change on a single Docker Compose host, both projects are connected and either one can take a call, so a success in Claude doesn't tell you which project handled it. Keep making tool calls from Claude until the new project's own proxy log proves it served one:

```bash
docker compose -p "${NEW:?}" logs mcp-proxy
```

`NEW` holds the second project's name. You need `request completed` with status `200` or `202`, and every call along the way must succeed. A single failed call means the first project stays up: run `docker compose -p "${NEW:?}" down`, then undo or correct the edit immediately.